**Q: How does `unwrap()` know my Managed Agents webhook secret? I don't see it passed anywhere.**

It comes from the environment. `client.beta.webhooks.unwrap()`, the SDK method that verifies Managed Agents webhook deliveries, reads the signing secret from the `ANTHROPIC_WEBHOOK_SIGNING_KEY` environment variable. In the Python SDK, constructing the client picks the variable up:

```python
import anthropic

client = anthropic.Anthropic()  # reads ANTHROPIC_WEBHOOK_SIGNING_KEY from env
```

Set the variable to the `whsec_`-prefixed secret that the Console showed when you created the endpoint, and make sure it is present in the process before the client is constructed. After that, a call to `unwrap()` needs only the raw request body and the request headers.